How long does a cached prompt last on the Claude API? An entry has a lifetime of 5 minutes, and a developer who needs longer can set the 1-hour duration. There is no choice of cache type to make alongside that decision, since prompt caching supports just one. Its name is `ephemeral`, written as `{"type": "ephemeral"}` in the `cache_control` field.